A compile error on a `Promise<void>` annotation after upgrading the Claude Agent SDK for TypeScript to 0.3.332 or later can come from the call that sets the permission mode. Before that release, code could hold the call's promise under that type. Version 0.3.332 changed the result to either `undefined` or an object, `{ mode }`, naming the permission mode that now applies. The method is `Query.setPermissionMode()`.